The `gvisor` class on an existing Amazon EKS install of self-hosted Claude Managed Agents is removed by the Helm upgrade that switches sandboxes to `runc`, the standard container runtime. The command with that effect, once `cma-values.yaml` names the `runc` class, is:

```bash
helm upgrade cma kubernetes/chart --namespace cma -f cma-values.yaml --wait
```

Hold off on running it until you are finished with the sessions that use the `gvisor` class.